The customer-escalation skill in Anthropic's customer-support plugin (anthropics/knowledge-work-plugins repository) includes Pattern and Time among its grounds for escalating a support issue. A Pattern trigger is met when 3 or more customers report the same issue, when an issue that was supposedly fixed recurs, or when severity increases over time. A Time trigger is met when the issue has been open beyond its SLA (service level agreement), when the customer has been waiting unreasonably long, or when normal support channels aren't progressing.